A smart TV, kiosk or IoT device without a browser, or any device with limited input capabilities, can still obtain a Zoom user's authorization if the user approves it from a phone or computer instead. The OAuth flows guide of the partner-built Zoom plugin, in Anthropic's knowledge-work-plugins repository, assigns this scenario the grant type `urn:ietf:params:oauth:grant-type:device_code` and calls it the Device Authorization Flow.